# Worked example: upgrading a proxied client to `anthropic` Python SDK 1.x

A small service reaches the Claude API through a proxy. It runs on a `python:3.9` base image, declares `requires-python = ">=3.9"`, pins `httpx>=0.27`, and locks its dependencies with uv. Its one module that imports `httpx` does so only to configure the SDK.

**Interpreter.** SDK 1.x will not run below Python 3.10, so the team agrees to raise `requires-python`, the base image and the `3.9` CI entry, along with any matching trove classifier or tox/nox environment.

**Code.** The SDK now uses `httpx2`, the maintained fork of `httpx`. Only the first line changes, from `import httpx` to an aliased import:

```python
import httpx2 as httpx
from anthropic import Anthropic, DefaultHttpxClient

client = Anthropic(
    timeout=httpx.Timeout(60.0, connect=5.0),
    http_client=DefaultHttpxClient(proxy="http://proxy.example", transport=httpx.HTTPTransport(retries=1)),
)
```

Through the alias, `httpx.Timeout` and `httpx.HTTPTransport` now refer to `httpx2` classes.

**Requirements.** The manifest uses ranges, so the SDK entry becomes `anthropic>=1,<2`. A compatible-release project would have written `anthropic~=1.0`, or `^1.0` under Poetry, and an exact-pin project `anthropic==` followed by the latest 1.x. The `httpx>=0.27` line is replaced by `httpx2>=2.0`. Renaming the package while keeping `>=0.27` would be wrong, because `httpx2` numbering begins at 2.0. Matching the version that `anthropic` resolved is the other accepted choice.

**Lockfile.** The team runs `uv lock`. The counterparts in other toolchains are `poetry lock`, `pip-compile` and `pipenv lock`.